Standard speed on Claude Opus 5.6 comes from taking the fast mode setting out of your configuration. An agent in Claude Managed Agents needs one deletion, made inside its `model` object (C# and Go: `Model`). A Messages API call may need two, because the `fast-mode-2026-02-01` beta header should also go if it is being sent. The field to delete in both products is `speed`, which the C# and Go SDKs spell `Speed`.